**Task budgets: limits and risks**

A task budget, the token allowance on Claude Platform that all requests in an agent loop share and that the model sees counting down, counts tokens and not time. Its effect on elapsed seconds is therefore only indirect. The size matters as well: a budget that is too tight can lead the model to stop early or to scale the task down. Set it above what healthy tasks need and check quality on an evaluation.